**Q: One Claude for M365 span shows a connector fetch `error` next to HTTP 200. How can both be true?**

They measure different things. On the `agent.query` span sent to your OpenTelemetry collector for each turn, `mcp.fetch_status` says how reading the user's Claude account connector list ended, while `mcp.fetch_http_status` is the HTTP status of the last response the add-in received during that reading. With `error` or `timeout`, the status can still be 200, either from an earlier page of the list or from a response the add-in could not read.

`mcp.fetch_http_status` is absent when `mcp.fetch_status` is `not_attempted` or `no_auth`, and also when no response arrived.